"Claude Code 101" and "Claude Code in action" are both Claude Academy courses about Claude Code. The first has 12 lessons and 1 quiz, runs 1.5 hours, and teaches using Claude Code on your codebase so that tasks that took an afternoon can fit in one session. The second has 9 lessons and 1 quiz, runs 1 hour, and teaches running long, hands-off sessions that you can trust by steering, configuring, automating and verifying them.